**Can Claude send spans to a collector whose hostname only resolves inside our private network? It works from every machine in our VPC.**

No. The endpoint of a Claude API OpenTelemetry destination needs a hostname that exists and resolves to a public IP address. If it doesn't, expect the **Delivery** column in the Claude Console to show **Failing** with the error "Invalid address". A mistyped hostname that doesn't exist is the other likely cause of that message.

"Temporary DNS failure" is a separate error. It likely means the DNS lookup of the hostname failed, for example because its DNS server returned an error. Besides a public address, the endpoint must be OTLP/HTTP, accept protobuf encoding, and use an HTTPS URL on port 443.